**An Anthropic-looking URL that nobody registered**

A URL can begin with `https://identity.anthropic.com/issuers/` and still be unknown to your authorization server. If a Claude Managed Agents workload authorization grant (a beta feature in which Anthropic signs a JWT for an agent) names such a URL, don't request keys for it. Signing keys are fetched only for a customer issuer that you stored earlier, after getting it from the customer through a channel where you could confirm their identity. The value to test before any key request is the `iss` claim.